A logistics team keeps a one-off TypeScript script that sets up its shipment-tracking agent. Whenever someone wants to change the agent's setup, they edit the script on their own machine and run it, and nobody can say afterwards what changed or when.

For Claude Managed Agents, the recommended way to provision agents and environments is to define them as version-controlled files and sync them with the CLI command `ant apply`. The definitions then live in the team's repository with a history.

This splits the work in two. The CLI owns the control plane, meaning the creation and updating of agents and environments. The application code owns the data plane: it starts sessions through `client.beta.sessions.create`, using the stored agent ID.

Calls such as `client.beta.agents.create` and `client.beta.environments.create` remain available in the TypeScript SDK. They are for cases where provisioning must be done programmatically.